**Allowing only certain values for a tool argument (TypeScript Claude Agent SDK)**

Some arguments make sense only as one of a few known choices. A converter that handles three categories of unit should accept exactly those three strings for its category argument. In the Zod schema passed to `tool()`, that restriction is written with `z.enum()`, free text with `z.string()`, and numeric input with `z.number()`. To tell Claude what each field means, add `.describe()`.

```typescript
{
  unit_type: z.enum(["length", "temperature", "weight"]).describe("Category of unit"),
  from_unit: z
    .string()
    .describe("Unit to convert from, e.g. kilometers, fahrenheit, pounds"),
  value: z.number().describe("Value to convert")
}
```